**Q: I've used Claude for a long time and I'm curious how it picks the crisis hotlines it displays. Is it one fixed list that everybody sees?**

No, the selection depends on where you are. Anthropic works with ThroughLine, an organization that curates and maintains a global directory of verified crisis helplines. The resources shown in Claude are selected based on your location, so that the support options are relevant and local.

The banner that carries these resources is surfaced by a separate detection system, not by Claude directly, and may appear when a conversation touches on topics related to emotional distress, suicidal thoughts, or self-harm. You can also browse the ThroughLine directory yourself at claude.findahelpline.com.